**Server-side and client-side fallback on the Claude API**

Fallback, on the Claude API, means retrying a refused request on another model. A refusal shows up as a response with `stop_reason` set to `refusal`, and its `stop_details` field is the place to read first. The retry can be arranged in either of two ways. It can happen server-side, or the application can perform it in its own client code. A request that enables Resumable Messages (beta) follows that feature's guidance for `refusal`.